A sub-agent's extraction can stop before it has covered everything, and a closing tag around the text is no proof that the content is whole. One case is a report on Apple's Q2 FY2023 earnings: its Geographic Segment Performance list ends mid-sentence in the Americas item, at "$37.8B vs. $40.", and the closing `</info>` tag follows directly. The report came from Claude Haiku 5.5 acting as a sub-agent in the sample run of the Claude Cookbook's "Using Haiku as a sub-agent", published March 13, 2024.